**Moving our Claude API agent to a cheaper model is only a change to the model name, right? Nothing else to read up on?**

There is one more thing to check. A model switch is among the cost levers that interact with the Claude API's preserved thinking check, along with any change that edits conversation history, `system` or `tools`. Anthropic's Preserved thinking page documents which models run that check and what a failed check does on each model, so look up both your current model and the target model before writing the change. That page also governs which history edits are valid. The client-side pruning recipes in Anthropic's cost guide and cookbook don't account for the check, so don't treat them as proof that an edit is safe.